**Default effort for models without a saved level in Claude Code**

Some models in Claude Code have a saved effort level of their own and others do not. For the ones without, a default can be supplied from `~/.claude/settings.json`, `.claude/settings.json`, `.claude/settings.local.json`, or the managed settings an organization deploys. The key holding this default is `effortLevel`, one of the model and response settings.